Rival restaurants nearby are pulling in orders with special offers, and a restaurant manager has to decide whether to respond, change the menu, or look harder at her numbers first. Grab's Merchant AI Assistant, which is powered by Claude, addresses all three questions, as Anthropic's case study describes it. Its marketing insights offer advice on effective promotional campaigns when competitors boost sales through promos. Its strategic recommendations suggest new menu items based on local trends and competitor analysis. Its business analysis helps merchants analyze performance data and identify growth opportunities. Because Claude processes merchant-specific data, the recommendations are tailored to her business. The case study says this approach turns the Assistant from a simple help desk into a business advisor.